**List Service Account Workspace Members (Claude API, beta)**

List Service Account Workspace Members is an endpoint in the beta organization part of the Claude API. It returns the service accounts that are members of one workspace, which is identified in the URL path:

```
GET /v1/organizations/workspaces/{workspace_id}/service_accounts
```

Calls need an OAuth access token with the `org:admin` scope, and Admin API keys are not accepted. The list leaves out the implicit default-workspace membership and the memberships of archived service accounts. An archived workspace returns 400.